A new Amazon S3 bucket whose IAM roles carry fixed names like `anthropic-efs-ingest` won't activate as customer-owned storage under Enterprise Frontier Safeguards, which is in beta. The remedy is to delete its External Storage registration, register a new bucket name, and build from Anthropic's setup file. Role names are the first suspect for this failure. Next comes a setup that wasn't created from the setup file, and last an AWS organization policy blocking Anthropic. The Admin API's activate request signals the failure with a first `failed_checks` message that begins "Anthropic could not assume the verify role".